**We're moving our SDK worker out of its own process and into the server that receives our webhooks. Can we keep the SIGTERM handler we wrote for it?**

Replace it with the server's shutdown hook. `EnvironmentWorker`, the SDK's worker for self-hosted Managed Agents sandboxes (beta), installs no signal handlers, so something in your code has to cancel it, and the right place depends on where it runs. While the worker was its own process, your handler was the correct approach: a standalone worker is canceled from a signal handler that you write for SIGTERM and SIGINT. Inside a webhook server, the worker must not take over the server's signals. Cancel it from the server's own shutdown hook instead.